**Glossary: five terms from the Anthropic Ruby SDK**

The Anthropic Ruby SDK (the `anthropic` gem) is the Ruby client for the Claude API. These terms come up often in code that uses it.

**Auto-paginating iterator.** Claude API list methods return results one page at a time. Each list response in the SDK offers `page.auto_paging_each`, which requests further pages as needed so your code never asks for them by hand. When you want more granular control, use `#next_page?` and `#next_page` instead.

**BaseModel.** This is short for `Anthropic::Internal::Type::BaseModel`, the class from which every parameter object and every response object inherits. It supplies helpers such as `#to_h`, `#deep_to_h`, `#to_json` and `#to_yaml`, and it pretty-prints instances as well as the classes themselves.

**FilePart.** An `Anthropic::FilePart` wraps upload contents so that you choose the file name, the content type, or both: `Anthropic::FilePart.new(contents, filename: ..., content_type: ...)`. You pass it as the `file:` argument of `anthropic.files.upload`. If you don't need that control, the same argument takes the contents directly, as in `file: File.read("/path/to/file")`, or a `StringIO`.

**Stream idle timeout.** The `stream_idle_timeout` option limits how long a stream that has already started may go without data before it fails. The default is 5 minutes. The value is a number of seconds, or `nil` to remove the limit, and it can be set on the client or in a call's `request_options`.

**Tagged symbol.** This is the SDK's form of enum value. The gem ships comprehensive RBI files, the type definitions that Sorbet reads, yet it has no dependency on `sorbet-runtime`. For that reason it cannot provide `T::Enum` instances. Its enum values are symbols that carry extra type information for Sorbet and are always primitives when the program runs.